**`cacheScope`**

`cacheScope` is a required field of `DiscoverResult`, the object returned for the Model Context Protocol (MCP) `server/discover` request in specification version 2026-07-28. It accepts exactly two values, `"public"` and `"private"`, and indicates the intended scope of the cached response. The distinction is analogous to HTTP `Cache-Control: public` versus `Cache-Control: private`.

```ts
cacheScope: "public" | "private";
```